**I opened `/plugin` in Claude Code hoping to browse plugins, and the Discover tab just says `No plugins yet`. Is my install broken?**

The tab is empty because no marketplace is registered. Marketplaces are the catalogs that Claude Code installs plugins from, so without one there is nothing to show. The same condition makes `claude plugin marketplace list` print `No marketplaces configured` in your shell.

Inside a Claude Code session, add the official marketplace, `anthropics/claude-plugins-official`:

```text
/plugin marketplace add anthropics/claude-plugins-official
```

When the add works, **Discover** lists that marketplace's plugins. Type the command at the Claude Code prompt, because `/plugin` doesn't run at a shell prompt.